In a text adventure game on Claude Opus 5.6, the engine sometimes tells the narrator something that matters for one scene only, such as "the torch is flickering, so describe little." The developer doesn't want that note shaping later scenes or adding input tokens to every later request.

A turn-scoped system message in the Claude Messages API fits. It is a mid-conversation `role: "system"` message that reaches the model for one turn and then remains in the conversation history at no token cost. The game appends it after the player's message:

```json
{
  "role": "system",
  "clear_at": "next_user_message",
  "content": "The torch is flickering: describe only what is within arm's reach."
}
```

Once the player sends another message, the model stops receiving the text. The feature is in beta on the same models and platforms as other mid-conversation system messages and requires the `mid-conversation-system-clear-at-2026-08-21` beta header.